**Self-test: true or false about the Plugins API during a key outage**

Assume a Claude Enterprise organization that encrypts its plugin versions with a customer-managed encryption key, and assume that the key is currently unavailable. Judge each statement before reading the answer.

**1. A version with `components` set to `null` declared no components.**
False. During the outage, `null` can appear in `display_name`, `description`, `manifest_version`, `release_notes`, and `components` on every plugin and version in a response. It proves nothing about what was declared.

**2. After `DELETE /v1/organizations/plugins/{plugin_id}` returns `400 cmek_key_disabled`, the plugin still exists.**
True. This error can occur for a plugin in the library marketplace, which the organization's first upload creates. Deletion requires withdrawing the plugin's skills from claude.ai first, and that step cannot happen without the key.

**3. Nobody can change who uses an organization-owned plugin until the key returns.**
False. Installation settings, which control access for the whole organization or for one group, work normally throughout.

**4. The group ID for an installation setting is found through the plugin marketplace endpoints.**
False. Installation settings use `rbac_group_` IDs, and the group endpoints of user management supply them.

**5. Restoring the key fixes the `null` fields but leaves uploads failing with the encryption errors.**
False. Restoring the key clears every one of these effects. The five fields are readable again, the `cmek_key_disabled` and `cmek_key_network_blocked` errors stop on archive downloads, creates, version creates, and served-version changes, and library-marketplace deletes are no longer blocked by the key.